**Who triggers the cleanup of old context?**

When the Claude API itself should summarize older context within the request as soon as a token threshold is reached, the feature is threshold compaction. When the application wants to pick the moment at which Claude's summary takes the place of earlier messages, the Messages API offers on-demand compaction. An agent that has piled up stale tool results or thinking blocks may need them removed rather than summarized, and clearing such selected content is the role of context editing in the Messages API.